At a company with dozens of regional sales teams, the head of brand keeps finding decks and pages with altered colors and homemade components. He wants everyone to work from a single approved standard that individual staff can't change.

Claude Design, Anthropic's design product, has an admin role for larger teams that covers this. A person in that role can do two things: approve one standard design system, which is the shared set of components and standards that designs are built from, and lock down edits. Anthropic gives the purpose as making sure the work always matches company guidelines.

Claude Design lets users import one or several design systems, from a GitHub repo, design files, or raw uploads. With the admin role, the head of brand can settle on one of them as the standard for the team.